**Five product pages, addresses known, comparison wanted**

*My app on the Claude API stores the URLs of the items a shopper has shortlisted. I want Claude to go through those exact pages and compare them. What should I turn on?*

Use the web fetch tool. It fetches content from specific URLs and reads it, so it suits the case where you can already name the pages. Web fetch is a server tool: the Claude API runs it, and you don't send back a `tool_result`. The basic version is `web_fetch_20250910`.

Two cautions apply. Website publishers might retain any parameters passed in a URL that Claude fetches from their site. And if you limit access with `allowed_domains`, list domains only, because an entry containing a path never matches a web fetch URL.